Polly is a plugin listed in the Claude marketplace, at claude.com/marketplace/plugins/polly. Its listing says that it brings team engagement and participation workflows directly into Claude. With the plugin added, a user can create polls, surveys, standups, Q&A and more without leaving Claude. The marketplace page offers an "Add to Claude" link and summarizes the plugin with the line "Create polls, surveys, standups, Q&A, and more without leaving Claude".